# How to track several quality metrics in a Claude eval

Suppose an eval made with the `/claude-api build-eval` workflow started with one pass/fail score and now needs precision, recall and specificity. Per-case scores live in the `grade` field of `results.jsonl`, which in general accepts a bool, a number or a `{metric_id: number}` dict.

1. **Declare the metrics.** Add the metric ids and labels under `metrics` in `.claude/hillclimb/<flow>/_state.json`. The report uses that list to decide which columns to draw.

2. **Choose the order deliberately.** The report picks its headline metric by taking the earliest entry marked `kind: "binary"`, falling back to the first entry when nothing is binary. The Summary tab, lite report, trajectory file and `--verify` all track that headline. Put the most important metric first, and avoid leading with a format check that never varies.

3. **Write short labels.** A `label` should not exceed 14 characters, or the full viewer's legend trims it with an ellipsis. "Specificity" fits. Its definition, and any units or qualifiers, belong in `metrics.md`.

4. **Switch `grade` to a dict.** With more than one metric, this form is mandatory, and each case must supply every declared id. These two fields are part of a row:

```json
{"grade": {"precision": 1.0, "recall": 1.0, "specificity": 0.0},
 "explanation": {"specificity": "Flagged an item that was fine."}}
```

5. **Add judge reasoning if useful.** The `explanation` field is an optional sibling of `grade` that maps metric ids to strings for judge rubrics.

After the next run, open the report. Dashes across all metric columns indicate rows that still hold a bare bool or number, because the adapter takes scores from `grade` alone.